Claude comes to support ticket classification already pre-trained, so it can sort tickets effectively from just a few dozen labeled examples, that is, tickets marked with their correct category. Traditional machine learning processes need massive labeled datasets. For a team without such a dataset, this difference significantly reduces the time and cost spent preparing data.